What stays in your hands when the loop itself is managed for you? You pick the model and write the system prompt, with unchanged fields that move onto the agent definition. You supply context by way of skills, file resources or that system prompt. You declare custom tools and execute them in your client. You also configure web search and web fetch, with a reduced set of fields compared with the Messages API. These four areas are the developer's share of the work in the Claude Managed Agents beta.